**Where do the Civitatis plugin's prices come from, and which regions are covered?**

According to its listing in the Claude marketplace, the Civitatis plugin is built on real-time inventory and pricing from Civitatis itself. The listing describes Civitatis as "one of the leading online marketplaces for tours and activities." As for geography, the same listing says it covers destinations "across Europe, the Americas, and beyond." By that account, the tours on offer and the prices you see in Claude are drawn in real time from the Civitatis marketplace, and coverage extends past the two regions that are named.